**Obtaining and sending the token in MCP's OAuth Client Credentials extension**

The OAuth Client Credentials extension for the Model Context Protocol (MCP) requires a client to request an access token from the authorization server, using the client credentials grant, before it connects to the MCP server. The client then passes that token in the `Authorization` header of its HTTP requests to the MCP server:

```
Authorization: Bearer <access_token>
```